**Migration guide: from repeated full listings to activity polling**

If your Claude Enterprise integration re-lists every remote session through the Compliance API on each run, you can move most runs to an activity poll. Remote sessions include Cowork sessions in the cloud and Claude Tag sessions; coverage of some products is in beta. The Compliance Access Key needs the `read:compliance_user_data` scope.

**Keep one full listing as the baseline.** List all sessions in the default order (`created_at`), fetch the transcripts, and record when that run started.

**Switch the request.**

```bash
curl --fail-with-body -sS -G \
  "https://api.anthropic.com/v1/compliance/apps/sessions/remote" \
  -H "x-api-key: $ANTHROPIC_COMPLIANCE_ACCESS_KEY" \
  -H "anthropic-version: 2026-10-21" \
  --data-urlencode "order_by=updated_at" \
  --data-urlencode "updated_at.gte=2026-12-03T08:00:00Z" \
  --data-urlencode "limit=500"
```

Pass `next_page` back as `page`, resending identical parameters, until it is `null`. The list tracks new activity and stops on reaching the present.

**Remove old filters.** Besides the `updated_at.*` bounds, this order accepts only `organization_ids[]`. A leftover `user_ids[]` or `created_at.gte` produces a 400, as does an `updated_at.*` filter sent without `order_by=updated_at`.

**Compute the bound from run times.** Subtract about 2 hours from the start of the last run that reached a `null` `next_page` and fetched its transcripts; the baseline qualifies. The newest `updated_at` you received is unsafe, since it can lag by 1 hour or more in a long turn and times across sessions can be stored out of order.

**Plan for new limits.** Requests ordered by `updated_at` have a rate limit of their own, and the first page's `updated_at.gte` or `updated_at.gt` must be within the last 30 days. After a longer pause, run one full listing before polling again.

**Don't retire the full listing.** Run it occasionally. The poll doesn't report status changes or deletions, and it silently misses the rare activity whose time is recorded late or never. Transcript fetches are unaffected by that time.